When another process holds a file that Claude Code's Windows installer needs, recovery follows a fixed order. First shut the other PowerShell windows in which the installer is running. Next give antivirus software time to finish scanning and let go of the file. Finally, clear out `%USERPROFILE%\.claude\downloads` and start the PowerShell installer over:

```powershell
Remove-Item -Recurse -Force "$env:USERPROFILE\.claude\downloads"
irm https://claude.ai/install.ps1 | iex
```

These steps answer the message `The process cannot access the file ... because it is being used by another process`.